**Baseline in the single-agent-loop-kit plan: just a pass count?**

It covers more than that. In the `skill/templates/PLAN.md` template of Anthropic's single-agent-loop-kit repository, the baseline is the measurement of the system as it stands, and it carries the variant name `baseline`. Five things are recorded for it: tasks complete, latency per task, tokens per task, model calls per task, and how far the score moved between reps, meaning repeated runs of the eval. The entry sits at the end of the plan's Evals section, which is filled in during step 1. The Status section has a matching checkbox, "Main eval agreed and baseline measured (end of step 1)".